**My understanding is that `kicad-checks`, in the PCB Checker for KiCad plugin, only matters at the moment I'm about to order a board. Have I got that right?**

That is only one of its uses. The Claude marketplace listing for PCB Checker for KiCad names three situations for the `kicad-checks` component:

1. Before checking a KiCad board or schematic.
2. Before someone orders a PCB (printed circuit board).
3. When someone asks about DRC (design rule check) or ERC (electrical rule check) findings, Gerber files, drill files or a parts list from a KiCad design.

A question about a DRC finding or a drill file falls within its intended use even when no order is pending.